**Tying ad spend to pipeline and skipping exports in Claude Cowork**

For a recap to connect advertising spend with pipeline, Claude Cowork needs campaign performance and attribution data, which it can pull once HubSpot is connected. A team that keeps ad-platform and GA4 data in a warehouse can avoid pulling exports by adding the optional BigQuery connector. Google Drive completes the set of connectors suggested for an ad performance recap, and all three are added under Customize → Connectors.